Suppose you upgraded self-hosted Claude Managed Agents and the new release now causes trouble that you have no way to resolve. Going back to the release you ran before is called rolling back. If the upgrade never completed, hold off on that step and troubleshoot the failure, since finishing the upgrade may still be possible.